**We run a mix of Claude Opus, Haiku, and Fable on the Scale tier. What ceilings should our scheduler assume for each?**

Plan around three patterns in the Scale tier's standard Messages API limits. Claude Opus 5.6/5.5, Sonnet 5.6/5.5, and Haiku 5.5 allow 13,000 requests per minute (RPM), 10,000,000 input tokens per minute (ITPM), and 2,000,000 output tokens per minute (OTPM). Opus 5, Opus 4.x, Sonnet 5, Sonnet 4.6, and Haiku 4.5 keep those token limits but stop at 10,000 RPM. Claude Fable 5.2 allows 13,000 RPM with smaller token limits of 4,000,000 ITPM and 800,000 OTPM, and the Fable 5.1/Fable 5 group has the same numbers separately. Treat all of these as maximums, since they aren't guaranteed minimums.